The Anthropic-defined bash tool is what gives agents shell access in the Claude API's Python orchestration mode example. The example executes the tool's commands locally and applies no sandbox, so add one before going beyond local experimentation. A separate feature carries the mode reminders, the notices telling the model that the fan-out mode is active or has ended. They are mid-conversation system messages, available only on models and platforms that support them:

```python
due.append({"role": "system", "content": MODE_ENTER})
```